A writer who drafts an essay and asks Claude to proofread or translate it can get back text that carries a Claude mark, even though the ideas originated with the writer. Summaries and file conversions work the same way. Marked content can also change later, through modification, excerpting, or combination with other material. For both reasons, finding a watermark or C2PA Content Credential signals possible generation or processing by Claude without settling the content's whole provenance, and a detected Claude mark is not fully conclusive.